**My tool crashed. What do I send back to Claude?**

*Client tool threw, so I have no output. Can I just leave out the result for that call?*

Don't omit it. The Claude API expects one `tool_result` block for every `tool_use` block in the assistant turn, including calls that failed. For a client tool (one that your own code runs), mark the failure by setting `is_error` to `true` on the result:

```json
{
  "type": "tool_result",
  "tool_use_id": "toolu_01A09q90qw90lq917835lq9",
  "content": "ConnectionError: the weather service API is not available (HTTP 500)",
  "is_error": true
}
```

The same flag covers a second situation: the call itself was invalid, for example because Claude left out a required parameter. In both cases the block goes in a `user` message like any other result.